Deal stage and amount may only be suggested, never entered, and no record is ever removed from the customer relationship management (CRM) system. Other writes go ahead only after approval, and the owner hears about a new contact before it is created. These limits keep the owner in control of the sales records during the step where outreach is logged, and they form the CRM gate of the grow-pipeline skill in Anthropic's Small Business plugin.